`skills/oauth/references/classic-scopes.md` is a reference file in the partner-built Zoom plugin of Anthropic's knowledge-work-plugins GitHub repository. It lists Zoom's classic OAuth scopes, the named permissions a Zoom app can hold, and under each scope it gives the associated APIs. The file credits https://developers.zoom.us/docs/integrations/oauth-scopes/ for its content. Among the Phone scopes, it describes `phone:master` as "View and manage all sub accounts' Zoom Phone information".